The Zoom plugin's macOS Video SDK skill, part of the partner-built Zoom plugin for Claude in the anthropics/knowledge-work-plugins repository, lists three prerequisites for a Zoom Video SDK macOS app. The first is an Xcode macOS app set up with the SDK frameworks. The second is a token backend service, which in the skill's implementation path issues the short-lived Video SDK token. The third is audio, video and screen permissions together with entitlement checks.